**We have several profiles in openshell-policy, some much wider than others. What keeps someone who creates a session from grabbing the generous one?**

In the openshell-policy design in anthropics/claude-quickstarts, profiles belong to environments, and the operator maps which environment gets which profile. On top of that, the setting `profiles.<p>.agents` lists which agents may run there. Together these hold a Claude Managed Agents session creator who wants a wider profile. Watch the empty case, though: when `agents` is left empty, any agent sent to that environment runs under its profile, so the list protects you only once it has entries.